Giving a Claude Managed Agents session on a self-hosted environment access to memory stores takes the same request shape a cloud session uses, with the same ceiling of 8 stores per session. The attachment happens when the session is created, by listing stores in `resources`:

```python
resources=[
    {"type": "memory_store", "memory_store_id": ..., "access": ...},
]
```

A Python, TypeScript or Go SDK worker then materializes the stores. Self-hosted sessions on Claude Platform on AWS or Claude Models on Google Cloud (Anthropic managed) cannot use them.